A ski resort's lift-status app is reviewed by parallel Claude workers on both Windows and Linux machines. Now and then, an entry that one worker saved has vanished from the shared results file.

The `journaled` helper in Claude Platform's orchestration mode example (Python) shows a safe write path for its journal, the JSON file of subagent results that many fan-out threads update:

```python
_journal_lock = threading.Lock()

with _journal_lock:
    journal = _load_journal()
    journal[key] = result
    temp = f"{JOURNAL_PATH}.tmp"
    with open(temp, "w") as file:
        json.dump(journal, file)
    os.replace(temp, JOURNAL_PATH)
```

The lock admits one thread at a time. Loading the file again while holding it picks up whatever other threads saved in the meantime. The updated contents go to a temporary `.tmp` file first, and `os.replace` then swaps that file into place, an operation that is atomic on POSIX and on Windows.